`/search` is a command in the Enterprise Search plugin from the Claude marketplace. It runs a query across all sources at once, where the sources are the company tools connected to the plugin, such as chat, email and cloud storage. The command supports filters, and the plugin's listing gives four as examples:

```
from:
in:
after:
type:
```